**Questions and answers: `api.anthropic.com` and self-hosted sandboxes**

These answers concern Claude Managed Agents (beta) sessions that each run in their own self-hosted sandbox, mainly under the `cma-sandboxes` Helm chart for Kubernetes.

*Which hosts go in `egress.fqdnGke.hosts`?*
This list takes effect when `egress.mode` is `fqdnGke`, a mode for GKE with Dataplane V2 that allows only port 443 on the listed hosts. Include each host that your agents' commands depend on, and keep `api.anthropic.com`.

*Can `api.anthropic.com` ever be dropped from the list?*
Yes, in the case where sandboxes call the API through a proxy.

*If the API is the only listed host, is data contained?*
No. Sandbox code can make API calls using its own Developer API key. With that key it can invoke features that contact other servers, such as the MCP connector, and data leaves that way. DNS lookups can also carry data out in this mode.

*Why doesn't the chart stop those API calls?*
Its controls apply to destinations. They determine the hosts that a sandbox can connect to, and they don't limit what the sandbox sends to a permitted host.

*What does stop them?*
Two measures work together. A proxy located outside each sandbox passes along only the calls that belong to that sandbox's session, and every other route to the API is blocked.

*Is there an example?*
The `anthropics/claude-quickstarts` repository has the NVIDIA OpenShell sandbox example under `managed-agents/self-hosted-sandboxes/openshell`. It uses a spawn script, in which the `ant` CLI claims work and calls your script to launch each sandbox.